**Q: I used to run `/claude-api` while driving Claude Code through Remote Control. Now it won't run there. Did I break something?**

Nothing is broken on your side. Claude Code 2.1.285, released on September 29, 2026, changed `/claude-api` so that it can no longer be run from Remote Control clients.

The restriction is about where the command is issued: a Remote Control client can't run `/claude-api`. If a workflow of yours depended on triggering it remotely, plan to run it in Claude Code without going through a Remote Control client. You can confirm that your installation is 2.1.285 or later, and therefore includes this change, by running `claude --version`.